**Routing two tools, plus a fallback for names you don't recognize**

An agent with both a "create" and a "list" capability has to decide which code to execute whenever Claude asks for a tool. It also needs an answer for a tool name it has no branch for. Python agents on the Claude API can cover both with a chain of `if` checks on the `tool_use` block's `name`, ending in a returned `{"error": ...}` dictionary. The block's `input` arrives as the second argument. This dispatcher is `run_tool(name, tool_input)`.

```python
def run_tool(name, tool_input):
    if name == "create_calendar_event":
        return {"event_id": "evt_123", "status": "created", "title": tool_input["title"]}
    if name == "list_calendar_events":
        return {"events": [{"title": "Existing meeting", "start": "14:00", "end": "15:00"}]}
    return {"error": f"Unknown tool: {name}"}


result = run_tool(tool_use.name, tool_use.input)
```